**Does using only the GitHub part of Claude Managed Agents change the HIPAA answer? I figured a repo mount might be rated on its own.**

It doesn't change anything. GitHub access, the beta Managed Agents feature that mounts a repository in the session sandbox and connects the agent to the GitHub MCP server, is not eligible for HIPAA. The reason sits one level up: Claude Managed Agents is not HIPAA eligible, and that status covers every one of its sub-features. GitHub access is one of those sub-features, so it carries the same status as the rest of the product. Limiting your agent to cloning, reading or pushing code leaves the answer where it was.